**Q: Got "API key has expired." from the Compliance API. Do all the key types run out eventually? What's the fix?**

Only one type produces this message. `API key has expired.` is a 401 response with the type `authentication_error`, and it means that the expiration date of a Console Admin API key (`sk-ant-admin01-...`) has passed. Create a new key and switch your integration to it.

Compliance Access Keys (`sk-ant-api01-...`) are not created with an expiration date. They can still fail with a 401 for other reasons: `API key is invalid.` when the value sent matches no usable key, or `API key has been deactivated.` when the key was disabled or deleted.